**Decision guide: where Claude Team and Claude Enterprise differ when you enforce an AI use policy**

A nonprofit that has signed an AI use policy backs it with a few organization settings. Some behave identically on the Team and Enterprise plans, and others depend on the plan.

| Question | Team | Enterprise |
|---|---|---|
| Where do I see who holds each role? | Organization settings > Members | The same page, and custom roles can also be added |
| Can I limit a connector to certain staff? | Only by policy rule, since an added connector is available to all staff | Yes, custom roles can grant connectors or individual actions to specific groups |
| Are project sharing and public projects allowed by default? | Yes | Yes |
| What comes before turning on memory? | No retention step applies | Settle retention first, because the retention setting affects memory |

**Owners.** Whichever plan you hold, Anthropic advises nonprofits to keep Owners to one or two named people, one of whom is also the policy owner.

**Connectors.** If access to a connected system must be restricted to one group by a technical control, that points to Enterprise. A Team organization writes the restriction down and relies on staff to follow it.

**Projects.** The default lets any staff member make a project visible to everyone in the organization, which is fine for most. Where teams handle confidential casework, turn Public projects off under Organization settings > Data and privacy.

**Memory.** This feature lets Claude keep context between chats. An Owner enables it under Organization settings > Capabilities, and it remains off for each person until they switch it on under Settings > Memory. It isn't available with HIPAA or public-sector agreements.